**Do `zoom` results get a pass on image size limits?**

*My executor for Claude's `computer_toolset_20260801` resizes full screenshots, but it returns zoomed regions at whatever size I capture them. Fine?*

Only when those captures happen to fit. Zoom images follow the same rule as screenshots: each one you put in a `tool_result` must already be within your model's image size limits. The Claude API won't scale it down on arrival. It rejects an oversized image with a validation error.

You also can't solve this through configuration, since the toolset takes no display dimensions. Run the output of both the `screenshot` and `zoom` member tools through a size check in your own code, and resize anything over the limit before you build the result.